**I run our Jira projects and I'm a little nervous. If a colleague connects Atlassian to Claude, Claude can start deleting Jira issues right away, can't it?**

Not by default. In the Atlassian connector for Claude, which is Atlassian's Rovo MCP Server, Jira delete tools and project-administration tools are off unless your organization admin enables them. More broadly, which read, write and delete operations are available through the connector is controlled in the admin's Rovo MCP server settings, so the organization admin decides what is switched on. Every action also runs with the connecting user's existing Atlassian permissions, so even if the admin turns on the Jira delete tools, Claude works with that colleague's Atlassian access.